**What `temperature` should I use with Claude Haiku 5.5?**

*I'm porting a request from Claude Haiku 4.5 and my wrapper always sets `temperature` and `top_p`. Which values are best for the new model?*

Don't send any. Requests to Claude Haiku 5.5 should leave out all three sampling parameters: `temperature`, `top_p` and `top_k`. Remove them from your wrapper's calls to this model, and steer its behavior through prompting. If you used those settings to get a certain style of output, describe that style in the prompt. A Messages API request body without them looks like this:

```json
{
  "model": "claude-haiku-5-5",
  "max_tokens": 16000,
  "messages": [{ "role": "user", "content": "..." }]
}
```